`items.period_to_date_spend`, returned by the `anthropic_beta_effective_spend_limits` data source in the public beta Anthropic Terraform provider, is the member's spend so far in the current period. It is a non-negative decimal string in the minor unit of the row's `currency` (cents for USD). Metered usage is not rounded to whole cents, so the value may carry fractional minor units up to three decimal places, as in `"12050.5"`. It reads as `"0"` when the spend reading is temporarily unavailable.

```hcl
data "anthropic_beta_effective_spend_limits" "all" {}

output "spend" {
  value = [for row in data.anthropic_beta_effective_spend_limits.all.items : row.period_to_date_spend]
}
```